# How to start Collaborate mode in a Zoom App

These steps follow the Collaborate mode example in the `zoom-apps-sdk` skill of the Zoom plugin. That plugin helps Claude plan, build and debug Zoom integrations, and it lives at `partner-built/zoom-plugin` in Anthropic's knowledge-work-plugins GitHub repository. The goal is an app whose state is shared live by everyone in a meeting, so that an edit by one person appears for all participants in real time. The plugin's guide calls this "like Google Docs for Zoom Apps".

**Step 1. Import and configure the SDK.** The Zoom Apps SDK comes from the `@zoom/appssdk` package. The example passes `zoomSdk.config()` a list of seven capabilities, which name the SDK calls and events listed below, together with `version: '0.16'`.

```javascript
import zoomSdk from '@zoom/appssdk';

await zoomSdk.config({
  capabilities: [
    'startCollaborate', 'onCollaborateChange',
    'connect', 'postMessage', 'onConnect', 'onMessage',
    'getMeetingUUID'
  ],
  version: '0.16'
});
```

**Step 2. Have the host start the mode.** It is the host who makes this call. Setting `shareScreen` to `true` also shares the app screen.

```javascript
await zoomSdk.startCollaborate({
  shareScreen: true  // Also share the app screen
});
```

**Step 3. Listen for collaborate state changes.** Register a handler for `onCollaborateChange` with `addEventListener`. In the example the handler only writes the event to the console.

```javascript
zoomSdk.addEventListener('onCollaborateChange', (event) => {
  console.log('Collaborate state changed:', event);
});
```

The first two capabilities in the list, `startCollaborate` and `onCollaborateChange`, match the call in step 2 and the event in step 3.